For the strictest residency requirements, Anthropic recommends an option in which the Microsoft 365 connection stays between the user's device and Microsoft. That option, which Anthropic presented on June 22, 2026 to organizations running Claude Desktop through AWS, Google Cloud, or Microsoft Foundry, is the local connector.